**Q: Our developers have Claude Desktop push and pull from Azure DevOps and CodeCommit over SSH. Does the "older servers" notice affect that?**

Yes. In Claude Desktop chats and tasks, Git over SSH will stop working with both Azure DevOps and AWS CodeCommit. This is part of the security change behind the notice "Claude may stop connecting to some older servers," which applies to Claude for Government and to Claude Desktop on third-party (3P). That includes 3P with the Enterprise Admin Console, where users don't see the notice.

Nothing is broken yet, because the notice is an advance warning. Be ready by January 4, 2027, a date that replaces any other one shown in the notice or the changelog. To prepare, have users set up HTTPS credentials for the service and point each clone's remote at the repository's `https://` URL.